`user_actor` is the `type` of the object that identifies an organization member in a List Connectors response (`GET /v1/organizations/connectors`, Claude API). The example response uses it for both `created_by` and `updated_by`:

```json
{
  "email_address": "email_address",
  "name": "name",
  "type": "user_actor",
  "user_id": "user_id"
}
```

`name` and `email_address` are null once the person has left the organization or deleted their account. Connectors are remote MCP servers added for members. The API is in beta for Claude Enterprise organizations only, not Claude Platform (Claude Console) organizations or those with HIPAA readiness enabled.